Dozens of throwaway test conversations have piled up in a QA engineer's Claude account, and he would rather clear them as a batch than deal with each separately.

The new look for Claude on the web and Claude Desktop lets him delete several chats from Library, the sidebar area that lists chats and artifacts by day. He goes to Library > Type > Chats, which narrows the list to chats. Then he clicks the filter icon and chooses Select to pick the chats he wants to delete.

These steps belong to the new look, which is in beta and rolling out gradually on Free, Pro, Max, and Ultra plans. He can confirm he has it by clicking his initials or name in the lower left corner and checking for "Back to the old look."